**Q: Our Ruby seeding script for agent memory is being rewritten in either Rust, Go or C#. How much does the create call change?**

The spelling changes in each language, and Go also changes the verb. For Claude Managed Agents memory stores (beta), Ruby uses the same form as Python, `client.beta.memory_stores.memories.create()`. The alternatives are:

- Rust: `client.beta().memory_stores().memories().create()`
- Go: `client.Beta.MemoryStores.Memories.New()`
- C#: `client.Beta.MemoryStores.Memories.Create()`

In Go and C#, the `path` and `content` fields are capitalized as `Path` and `Content`. Create doesn't overwrite in any language, so a script that changes existing memories needs the update method as well. Go and C# spell that one identically: `client.Beta.MemoryStores.Memories.Update()`.